**Is `generate_tool_call_response()` safe to call on every turn?**

*I thought `runner.generate_tool_call_response()` in the Python tool runner was just a getter, so I call it after each turn whatever happened. Any harm in that?*

It isn't a getter: the method executes the tools. With the Anthropic Python SDK's beta tool runner, `client.beta.messages.tool_runner(...)`, look at the turn's `stop_reason` first, which is the field that says why Claude stopped generating. If the value is anything other than `tool_use` or `pause_turn`, stop the loop right there and never call the method for that turn. A `max_tokens` stop is one such case, and with eager input streaming it can leave a partial tool input.

```python
message = stream.get_final_message()
if message.stop_reason not in ("tool_use", "pause_turn"):
    break
tool_response = runner.generate_tool_call_response()
```